A team building a recipe-planning app locked its staging environment to the same release of Claude's meal-plan instructions as the live app. Now each revision that an author uploads sits untested until someone remembers to edit the staging config.

The instructions are an Agent Skill managed through the Skills API on Claude Platform, and the two environments call for opposite version settings. Development and testing should use the latest versions of Skills, so that changes are validated before they are promoted to production. Production should pin each Skill to a specific version.

The `version` setting controls this. A request that omits `version` uses the latest version, so the team can drop the pin from staging and each new upload gets exercised there right away. The live app keeps its explicit `version`, which changes only after the new release passes the full evaluation suite and a security review.